**Q: How do I turn on logs in the Zoom Meeting SDK for Windows, and where do they end up?**

Set two fields on `InitParam`, the SDK's initialization parameters. The Windows troubleshooting checklist in the partner-built Zoom plugin for Claude (anthropics/knowledge-work-plugins), written for SDK v6.7.2.26830, shows it this way:

```cpp
InitParam initParam;
initParam.enableLogByDefault = true;  // Enable logs
initParam.enableGenerateDump = true;   // Enable crash dumps
```

`enableLogByDefault` switches on logging, while `enableGenerateDump` is the separate setting for crash dumps. The log files go to `%APPDATA%\Zoom\logs\`, which written out in full is `C:\Users\[username]\AppData\Roaming\Zoom\logs\`, with your Windows user name in place of `[username]`.